A design operations lead remembers a prototype site that a colleague built with Claude last year, but it is missing from the inventory that IT pulls every month. He suspects that the export script has a bug.

The script calls List Code Artifacts in the Claude Compliance API, `GET /v1/compliance/apps/code/artifacts`, which lists the Artifacts (pages, sites, Docs and similar items) owned by organizations under the parent organization. That endpoint leaves out three groups on purpose. It does not return Artifacts that were permanently deleted, Artifacts that data retention removed, or Artifacts owned by a child organization that has since been deleted.

Before IT debugs the script, they can check whether the prototype falls into one of those groups. If the colleague's team belonged to a child organization that was later deleted, the missing entry is expected behavior.